**A developer's allow rule can beat an organization's soft block**

An organization may distribute a `soft_deny` entry through managed settings and still find that a developer's own `allow` entry overrides it. Developers can't delete managed entries, but they can extend `environment`, `allow`, `soft_deny`, and `hard_deny`, and Claude Code's auto mode classifier treats allow rules as exceptions to soft blocks. This follows from how Claude Code merges the `autoMode` settings block across scopes: additively, so the merged configuration shouldn't be treated as a hard policy boundary.